**Generating a typed client for Claude Managed Agents. I've stubbed four resource classes: agents, sessions, environments, containers. Do the paths all follow the same pattern?**

Three of them do, and the fourth should be deleted. Claude Managed Agents has four core concepts, but only three are exposed through endpoints:

```
/v1/agents
/v1/sessions
/v1/environments
```

The container, which is the isolated compute instance where the agent's tools execute, has no endpoint. You influence it indirectly: an environment is the template that defines the configuration for provisioning containers, and the agent loop acts on the container through tool calls. Your client needs an agents class, a sessions class and an environments class.